A team designing an agent on Claude Fable 5.1 lists its slow custom tools and finds that one performs a deploy and another returns text that the team does not control. Both findings call for safety planning ahead of implementation, and the deploy deserves the most attention, as would any risky step like a payment. When such tools deliver late results through async tools on the Messages API (select models), the subject to work through first is handling async tool output safely.